**Q: How do I stop the model from seeing the skills and commands that ship with Claude Code?**

Claude Code 2.1.169 added two controls for that. One is a setting named `disableBundledSkills`. The other is an environment variable named `CLAUDE_CODE_DISABLE_BUNDLED_SKILLS`. Both serve the same purpose: they hide bundled skills, workflows and built-in slash commands from the model. Note the scope, which is wider than the name suggests, since workflows and built-in slash commands are hidden along with skills. Choose the setting if you prefer to configure Claude Code through settings, or the environment variable if you prefer to control it from the environment.